For years, a walking-tour company has published audio scripts in one recognizable voice: dry, unhurried, fond of small historical asides. Its developer generates the long drafts with Claude, using a style prompt polished on a previous model. The upgrade checklist for Claude Sonnet 5 covers errors and latency and says nothing about how the scripts read.

Voice belongs on that checklist. As with any new model, prose style in long-form writing might shift on Claude Sonnet 5. A style prompt adjusts the model's baseline way of writing, and that baseline may not be the one the prompt was written against. A product that relies on a specific voice should therefore re-evaluate its style prompts against the new baseline.

In practice, the developer runs the existing prompt on Claude Sonnet 5, reads full-length scripts next to approved ones, and revises the prompt wherever the voice has moved.